**Why a custom role can gain the unified Claude experience without an admin enabling it**

An Enterprise admin who disabled the combined chat and Cowork experience for a custom role may find it enabled on December 8, 2026. This happens when nobody has made an explicit on or off choice for the whole organization, so it is still running on the default, and the role includes both Chat and code execution. A per-role "off" doesn't block the change, though it can be reapplied afterward. An admin's organization-wide choice exempts the organization. The setting involved is Chat and Cowork unified.